Halfway through comparing venue listings with Claude in a browser tab, a wedding planner has to close his laptop and drive to a client meeting. He would like to pick the work up from his phone afterward.

The Claude in Chrome side panel allows this. Anthropic's changelog states: "You can start a task in a tab and finish it later in the Claude desktop, web, or mobile app." The side panel is now a Claude Cowork session, and its browser conversations are saved to history and continue in the Claude apps. The planner can start the comparison in the side panel, then finish it in the mobile app after the meeting, or in the desktop or web app back at the office. At the announcement, the new panel was on Ultra, Max, and Team plans and rolling out to Pro.